A design agency invites freelancers into some Slack channels as guests. The developer who manages Claude there needs to know what decides Claude's behavior while such a guest is present, since nobody has configured anything for it.

That is the role of `guest_policy` in the Claude Tag API (beta, Claude Enterprise organizations only). It takes a guest policy object and controls what Claude does while a Slack guest is in the channel. In claude.ai it is labeled **How should Claude work in channels with guests**.

The nearest level's value applies: the channel's own, then its workspace's, then the organization's Slack defaults. When none of these sets a policy, as at this agency, the value that applies is:

```json
{"type": "restrict"}
```

A policy stored on the workspace covers every client channel that stores none of its own.